**Q: We just bought Claude seats for our nonprofit. Should I book training sessions first or collect use cases?**

Neither comes first. Claude Academy's tutorial on data handling and AI use policy for nonprofits recommends starting by writing down how to use AI safely at work and what the guardrails are. Training and use cases are part of a good rollout, but they build on that written foundation.

The advice holds whether you're at the very beginning or partway through. Some seats may be sitting idle, and some staff may already be using personal AI accounts you have no view into. The tutorial runs in three phases and is written for the Team plan, with callouts where Enterprise differs. It isn't product training or a settings walk-through.